Grading by the tests already present in a codebase, a plain API agent doing the work, and output limited to 128,000 tokens make up the setup behind one set of Claude cost and accuracy figures. The limit left every Claude Sonnet 5.5 attempt intact in the runs dated September 24, 2026. This setup describes the API measurements on Anthropic's internal agentic-coding benchmark, which covers 370 repository tasks.